**Permission mode in the Claude message box: Manual and Auto**

Permission mode is a setting that the Claude message box may have, and when it does, the choice applies to the whole conversation. In **Manual**, Claude asks before it uses a connector tool whose permission is **Needs approval**. In **Auto**, Claude can use that tool without asking, unless an automated check flags the action as risky. On Team and Enterprise plans, Claude may still ask in **Auto** before using a tool that can make changes, unless an admin allows it. New conversations can start in **Auto**, so check the mode before starting.